**First move when an in-house agent deployment misbehaves**

A logistics company runs its shipment-tracking agents on its own servers. One morning sessions start acting oddly, and the on-call engineer is about to spend hours digging through configuration files.

With self-hosted Claude Managed Agents, troubleshooting begins with a simpler check: confirm that the deployment runs the latest release. The exception is a deployment that is partway through an upgrade or a rollback, where this check does not come first.

A sister team at the same company wants its own deployment and asks how to get one. Access to self-hosted Claude Managed Agents is by request, through an Anthropic account team. Someone who belongs to a Claude Console organization that already has access can sign in to the Claude Console at https://platform.claude.com and switch to that organization.